**Why does `accept()` throw on an undocumented property? (Anthropic Java SDK)**

A logging helper reads an undocumented property from a Claude API response through `_additionalProperties()`, which returns a `Map<String, JsonValue>`. It works for booleans and numbers, then throws when the value is a string.

```java
JsonValue value = client.messages().create(params)
    ._additionalProperties()
    .get("secretProperty");

String label = value.accept(new JsonValue.Visitor<>() {
    @Override
    public String visitBoolean(boolean value) {
        return "boolean";
    }

    @Override
    public String visitNumber(Number value) {
        return "number";
    }
});
```

**Cause.** A `JsonValue.Visitor` has one method per kind of value: `visitNull`, `visitBoolean`, `visitNumber`, `visitMissing`, `visitString`, `visitArray` and `visitObject`. Any method left unimplemented delegates to `visitDefault`, and `visitDefault` throws unless it is overridden. The string reached the unimplemented `visitString`.

**Fix.** Implement `visitString` and the other methods that the value might need, or override `visitDefault` to supply a fallback for all of them.

**Related case.** For a documented property, start from its underscore-prefixed accessor, which returns the raw value as a `com.anthropic.core.JsonField`:

```java
JsonField<String> id = client.messages().create(params)._id();

if (!id.isMissing() && !id.isNull()) {
    Optional<String> text = id.asString();
    Optional<MyClass> custom = id.asUnknown().map(value -> value.convert(MyClass.class));
}
```

The guard skips a property that is absent from the JSON (`isMissing()`) and one set to literal null (`isNull()`). `asString()` checks whether a string was provided, with `asNumber()` and `asBoolean()` as counterparts. When the value is not the documented type, `asUnknown()` with `convert()` attempts to deserialize it into your own class, here `MyClass`.